**What is `/feature-dev`, and do I have to type anything after it?**

`/feature-dev` is the command of the Feature Development Plugin, defined in `plugins/feature-dev/commands/feature-dev.md` in the GitHub repository anthropics/claude-plugins-official. Its frontmatter describes it and marks the argument as optional:

```
description: Guided feature development with codebase understanding and architecture focus
argument-hint: Optional feature description
```

You can run it bare or follow it with a description of the feature, as in `/feature-dev Add user authentication with OAuth`. Whatever you type is inserted into the prompt through the `$ARGUMENTS` placeholder, on the line `Initial request: $ARGUMENTS`.